**No `always_ask` anywhere, yet the call paused**

A developer who never configured an agent to ask for approval can still find a tool call waiting for one in the Claude Managed Agents beta (`managed-agents-2026-04-01`). Two situations put `"evaluated_permission": "ask"` on a tool-use event. One is the `always_ask` permission policy. The other needs no such setting: a tool's policy evaluates the call and arrives at no determination, so the call waits for the client to allow or deny it. The policy that behaves this way is `auto`, written as `"permission_policy": { "type": "auto" }`.